**I've covered earnings for years and I care about inputs. What documents is Claude told to pull when the earnings command in Anthropic's financial-services repo writes an update?**

Five kinds of material, with an instruction to search for the latest of each. The earnings command in the equity-research plugin of anthropics/financial-services lists the earnings release (the press release), the 10-Q filing from SEC EDGAR, the earnings call transcript, the investor presentation or supplemental materials, and consensus estimates from Bloomberg/FactSet. The report template's sources pages then link the earnings release, the Form 10-Q on EDGAR and the transcript with clickable hyperlinks, and cite consensus estimates as "Bloomberg as of [date]".